**Limiting Snowflake's reach in Claude Tag before saving**

Snowflake access in Claude Tag can become available in all workspaces and channels the moment an admin saves the connector. This happens when the credential is the first one added for that service from the **Claude's connectors** tab. For an admin who intends a narrower rollout, the time to review where a new connector applies is ahead of saving.